# Claude Code's four streaming idle timers

A streaming model response can fall silent because its connection has died. Claude Code guards against waiting forever with four independent timers. Each one aborts the response when a particular kind of silence lasts too long, so the request fails instead of hanging.

**The first-byte deadline** watches the start of the exchange. It fires if no response headers come back after Claude Code sends the request. For the first attempt, the default wait is 180 seconds on the direct Anthropic API and 300 seconds on Claude Platform on AWS or Amazon Bedrock, where it is opt-in. One more second is added for every 32KB of request body.

**The event-level watchdog** watches meaning. It fires when no response events parse, has a default of 300 seconds, and is active on every provider.

**The byte-level watchdog** watches the wire. It fires when no bytes arrive at all; server-sent event (SSE) keep-alive pings count as bytes. The default is 180 seconds on the direct Anthropic API. It is 300 seconds on Claude Platform on AWS, on Amazon Bedrock (again opt-in), in a Claude apps gateway session, and through a custom `ANTHROPIC_BASE_URL`.

**The body idle timeout** also responds to an absence of bytes, and its count includes the time spent waiting for response headers. Its default is 5 minutes. It applies to providers other than these three: the direct Anthropic API, Claude Platform on AWS, and Amazon Bedrock with `CLAUDE_ENABLE_BYTE_WATCHDOG_BEDROCK=1` set. The variable `API_FORCE_IDLE_TIMEOUT` can change that coverage: `0` turns the timeout off and `1` turns it on for every provider.

Neither the first-byte deadline nor the byte-level watchdog runs on Google Cloud's Agent Platform or Microsoft Foundry.